**Q: Say I message Claude Code through a channel while I'm out getting lunch, and it needs my approval to run a tool. Does it skip that step, or what happens?**

The session pauses. When Claude hits a permission prompt while you're away from the terminal, Claude Code waits for your answer.

Some channels let you answer from wherever you are. A channel is an MCP server that pushes events into your running session (a research preview feature), and servers that declare the permission relay capability can forward these prompts to you, so you can approve or deny remotely. The sender allowlist gates the relay: anyone who can reply through such a channel can approve or deny tool use in your session, so allowlist only senders you trust with that authority.